An operations consultant, Hye-jin, is writing a one-page handout for a client's staff. She wants to list which automation jobs they can hand off in GoHighLevel and what each one is called.

The Workflow Builder for GoHighLevel plugin in the Claude marketplace includes eight skills, each built for one kind of request. As its listing describes them, explain-automations lists workflows and explains one step by step; audit-automation finds mistakes and gives fixes; design-automation builds a draft from a plain description; and change-automation edits an existing workflow. The skill publish-automation puts a workflow live or takes it off, check-automation-results reports how it performs, and trace-contact works out what happened to one person. The eighth, more-gohighlevel-tools, handles parts of GoHighLevel other than workflows when no other installed skill fits.